An interactive-fiction game names a backup model inside each request, so that the server can switch to it and the story keeps going. The developer is now moving the game from the Claude API to Claude in Amazon Bedrock and wonders whether the request body can stay as it is.

It cannot keep that part. The backup is declared with the `fallbacks` parameter, which is server-side fallback, and the `bedrock-mantle` endpoint does not support it. The replacement is the client-side fallback pattern, where the fallback is handled in the game's own client. The developer removes `fallbacks` from the request and implements that pattern.

Model IDs change in the move as well, because on `bedrock-mantle` they carry an `anthropic.` provider prefix, as in `anthropic.claude-opus-5-5` and `anthropic.claude-sonnet-5`.